**Q: I thought service tiers were an Opus-only thing. We mostly run Haiku and Sonnet, so are we excluded?**

Not necessarily; support goes by specific model. Through the Messages API on the Claude API, seven models support service tiers, the legacy feature that includes Priority Tier:

- Haiku: Claude Haiku 4.5
- Sonnet: Claude Sonnet 4.6
- Opus: Claude Opus 4.5, Claude Opus 4.6, Claude Opus 4.7, and Claude Opus 4.8
- Fable: Claude Fable 5

Compare your exact versions against that list, since availability is limited to these select models. A supported model isn't sufficient for Priority Tier, though. Your organization also needs a commitment for that model version, and Anthropic no longer sells commitments.